**Is there a simple test for which parts of a refused response the replacement model can read?** *I'm debugging a Resumable Messages agent, and the second model seems aware of some earlier paragraphs but not others.*

Yes: check whether a tool result appears later than the text. In Resumable Messages, a Claude API beta enabled with the `resumption-2026-10-08` header, the model that takes over a refused turn sees the refusing model's text only when a tool result follows that text. Take this order:

1. Text A
2. A tool call and its result
3. Text B
4. The `fallback` block, which marks the handover

Text A is visible to the new model because a tool result comes after it. Text B has none after it, so the new model doesn't see it and starts that text again after the `fallback` block.